**NetSuite has several cost-looking fields on an item. Which one does Claude for Manufacturing use?**

That gets settled at onboarding. Because NetSuite is customised and one idea can live in several fields, the Claude for Manufacturing `onboarding` skill records which field holds each kind of cost and the order in which skills read them. The usual fields and their read order are: first, standard cost in `standardcost`, which applies only with Standard Costing on; second, average cost in `averagecost`; third, last purchase price in `lastpurchaseprice`; and fourth, purchase price in `cost`. These are the typical NetSuite homes, so onboarding records where each meaning actually lives on the plant's own account.